**Q: A teammate told me never to open a Claude Code background session right after dispatching it, because opening it too early kills it. Is that still true?**

That advice describes older versions. Before v2.1.246, opening a just-dispatched background session while its process was still starting could stop it and show `Session <id> was stopped while the respawn was in flight`. From v2.1.246 on, opening the session at that moment waits for the process instead.

The message can still appear for a different reason: you open a session whose process isn't running, and another Claude Code process, such as `claude stop` in another terminal, stops it during the restart. If that stop wasn't intended, reopen the row in agent view or run `claude respawn <id>`.